Three product teams at a legal-research startup each have their own pool of agent sandboxes, and one engineer plans to paste the same commands three times. The startup runs self-hosted Claude Managed Agents on Google Kubernetes Engine (GKE) and has reached step 3 of the move from Agent Sandbox `v1alpha1` to `v1beta1`.

From the top directory of the server's release archive, step 3 deletes the warm pools (`sandboxwarmpools` objects), upgrades the sandbox chart, and restarts the dispatcher and any egress gateway. The dispatcher is the component that gives each session its sandbox pod.

```bash
kubectl -n cma delete sandboxwarmpools --all
helm upgrade cma kubernetes/chart --namespace cma -f cma-values.yaml --wait
kubectl -n cma rollout restart deployment
```

Pasting these unchanged covers one environment only. Each run needs that environment's own namespace, Helm release, values files, and `--set` options. The engineer continues only after the upgrade succeeds.